Code Review in Claude Code can apply a repository's review instructions partially: the root `REVIEW.md` takes effect, but files that it names on its include lines are left out. This differs from the cases where the root file is skipped altogether. On a GitHub pull request, you can recognize the partial case by a **Claude Code Review** check run message containing "include line(s) in the root REVIEW.md were skipped on this review".